A passing wording check does not prove that nothing was lost when a subagent is called as a tool. The conversion introduces two handoffs, the call into the subagent and the result on its way to the customer's reply, and either may drop something unnoticed. Hence passing tasks get their traces read along with failing ones: were all needed facts in the call, and did the conclusion arrive intact? Comparing the number of caveats in the result with the number in the reply is part of the check. Anthropic's single-agent-loop-kit requires this in step 4 of its skill.